**I'm not an admin. I added a plugin to our Claude Tag channel last week and could remove it fine, but another plugin in the list won't go away. Bug?**

That's expected. On the channel's Configure page, the **Tools and access** tab has a **Plugins** card listing the plugins Claude can use in that channel. A plugin bundles skills that teach Claude a tool or process. The card splits them into two groups. Plugins under **Added by members** can be removed by members, which covers yours. Plugins under **Added by your admin** cannot be removed by members, so check which group the stubborn one is in.

Members can also add plugins from this card, unless an admin has restricted editing to admins.